Each time a training cohort starts at an insurance call center, an administrator has to check who already belongs to a supervision group in the phone system and then put the new trainees into it. A contractor is automating this and needs the right permissions.

Zoom Phone calls these monitoring groups. The Zoom plugin's granular OAuth scopes reference, in the anthropics/knowledge-work-plugins repository, gives one scope for reading membership and another for adding to it:

```
phone:read:list_monitoring_group_members:admin
phone:write:monitoring_group_member:admin
```

The first is listed for "Get members of a monitoring group" and the second for "Add members to a monitoring group". Each also has a master form, `phone:read:list_monitoring_group_members:master` and `phone:write:monitoring_group_member:master`. The read scope's resource is plural with a `list_` prefix, while the write scope's resource is the singular `monitoring_group_member`, even though the endpoint adds members in the plural.